# Glossary for on-demand compaction on the Claude API

**On-demand compaction.** A beta feature in which the application chooses when to send a request with the `compaction` parameter, and Claude answers with a summary instead of a reply.

**Compaction block.** The single content block in that response. Its three fields are `type` (the value `"compaction"`), `content` (the readable summary) and `signature`. It goes back to the API exactly as it arrived.

**The swap.** The edit that the application makes to its own history once the summary returns: it deletes precisely the messages that it sent for summarization and puts the block at the front. Every request from then on holds one `compaction` block, no more and no fewer, and sends the `compact-2026-09-04` beta header.

**Valid placement.** The start of `messages`, in one of two shapes. The block can be an `assistant` message by itself, or it can be the opening content block of the first message, whether that message has the `user` or the `assistant` role.

**`compaction_block_misplaced`.** The 400 error returned when summarized messages are still positioned ahead of the block.

**Later messages.** Everything after the block. The API inserts the summary at the block's position and forwards these messages to Claude untouched. A reply that came in while the summary was being written is absent from the summary, so it follows the block. The result may be two `assistant` messages back to back, which is accepted because the block still leads.

**Compaction in the background.** A pattern built on that behavior, since turns taken after the compaction request was sent stay intact behind the block.

**Threshold compaction.** The other kind of compaction, with the opposite layout. Its block comes after the messages that it summarizes, and the API drops those messages so the application doesn't have to.